**Q: I coach teams on using Claude. Is there data on whether people who keep refining an answer are also more critical of it?**

Yes. Anthropic's AI Fluency Index (February 2026) compared Claude.ai conversations with iteration and refinement, meaning the user built on earlier exchanges instead of accepting the first response, against conversations without it. The link between iteration and fluency was especially pronounced for behaviors that evaluate Claude's outputs.

Users questioned Claude's reasoning in 17.9% of iterative conversations and 3.2% of non-iterative ones, which made it 5.6x more likely. They identified missing context in 22.8% versus 5.7%, or 4x more likely. The report presented these numbers as an association between the behaviors.